**A colleague told me that with the Zoom Video SDK UI Toolkit I have to tear the instance down myself when a session ends. Is that right?**

Yes. The ui-toolkit/web skill in the partner-built Zoom plugin (anthropics/knowledge-work-plugins) includes the cleanup in even its minimal working example, as a single line:

```javascript
uitoolkit.onSessionClosed(() => uitoolkit.destroy());
```

The `onSessionClosed` listener responds to the session ending, and `destroy()` cleans up the UI Toolkit instance, which the example imports under the name `uitoolkit`. Two of the skill's seven must-remember rules cover this point from opposite directions. One says to always call `destroy()` on cleanup, and the other says never to skip the `onSessionClosed` cleanup.